**Does the EFS bucket need a cloud account to itself?**

*I heard that customer-owned storage only works in a brand-new, empty AWS account. Our existing account already has other S3 buckets in it. Are we blocked?*

You aren't blocked. For customer-owned storage in Enterprise Frontier Safeguards (EFS, beta), a dedicated account is a recommendation, and an account that holds other buckets is also allowed. What Anthropic recommends has two parts. The cloud account should contain only this one bucket, and no other Anthropic organization should have used the account for customer-owned storage. If creating a separate account is practical for your team, that is the recommended home for the bucket that receives your workspace's Sealed Safety Data.